**Q: Which Claude model did Diode's engineers like best for circuit designs?**

Claude Sonnet 4.5, among the models tested. Anthropic reported on December 12, 2025 that it ran a blind head-to-head evaluation on a test set of generated reference designs, which are schematics of a chip and the supporting parts it needs. The evaluation used Claude Opus 4.1, Claude Sonnet 4 and Claude Sonnet 4.5. Electrical engineers at Diode Computers, the custom circuit board company that partnered with Anthropic on this work, preferred Claude Sonnet 4.5's reference designs 8 out of 10 times, according to Anthropic.